**curl headers for listing a service account's workspaces**

*Q: The curl example for List Workspaces For Service Account uses a variable named `$ANTHROPIC_API_KEY`, so I figure I paste in an Admin API key. What headers does the call actually need?*

The variable name is misleading on this point. The Claude API call uses an `Authorization: Bearer` header, and the value must be an OAuth access token with the `org:admin` scope. Admin API keys are not accepted. You can get the token from `ant auth login --scope org:admin` or a workload identity federation rule. The `anthropic-version` header is optional.

```bash
curl https://api.anthropic.com/v1/organizations/service_accounts/$SERVICE_ACCOUNT_ID/workspaces \
    -H 'anthropic-version: 2026-10-21' \
    -H "Authorization: Bearer $ANTHROPIC_API_KEY"
```

Put the OAuth token in `$ANTHROPIC_API_KEY` and the service account's ID in `$SERVICE_ACCOUNT_ID`.